**`update` on a forked message thread**

`update` lets a fork of the SDK message thread helper take new `system` or `tools` values, provided it is called before the fork's first turn. The original helper refuses such a change once its thread, a beta server-side conversation store, has a response. A fork, like a new thread started from `params`, sends the whole conversation in a new create request. Forks keep `thinking` and `redacted_thinking` blocks, which can cause a 400 after this change on Claude Fable 5.2 and 5.1, Claude Mythos 5.2 and 5.1, Claude Opus 5.6 and 5.5, Claude Sonnet 5.6 and 5.5, and Claude Haiku 5.5.